A US trial lawyer is sorting emails from her client's subsidiaries in Munich, Lyon and Antwerp, many written by company-employed lawyers. She needs to know whether to treat them all alike.

The privilege-log-review skill in the litigation-legal plugin of Anthropic's claude-for-legal repository says the answer varies by country. In Germany, the in-house lawyer known as the Syndikusanwalt has a hybrid status. Privilege depends on the capacity in which the lawyer was acting and on whether the communication falls in the "advocate" or the "employee" role. The skill adds that post-2016 registration rules changed the analysis.

For France, Belgium and some other EU countries, the skill notes that in-house lawyers may not be members of the bar, and their communications may have no privilege at all. It tells Claude to check the jurisdiction before classifying any in-house communication as privileged.